Claude Sonnet 4.5 has built-in context awareness, meaning that it tracks available tokens throughout conversations in order to manage context more effectively. Anthropic said on September 29, 2025 that this enhances both context management capabilities on the Claude Developer Platform: context editing, which clears stale tool calls and results, and the memory tool, which stores information in files outside the context window.